Case report forms (CRFs) may serve as source documents under the NIH/FDA Phase 2 and 3 clinical trial protocol template, which is used by the clinical-trial-protocol skill in Anthropic's anthropics/healthcare repository. Its wording is "It is acceptable to use CRFs as source documents." A condition comes with the permission: when a trial does this, the protocol should state in Section 10.1.9.1 what data will be collected on CRFs and what data will be collected from other sources.